**`max_tokens` of at least 64k for the `xhigh` and `max` effort levels**

`max_tokens` is the hard cap on tokens generated in one Claude Messages API request. When an agentic loop runs with a task budget, the beta advisory allowance for the whole loop, and effort is `xhigh` or `max`, set it to at least 64k so Claude can both think and act within each request. A Python example for Claude Opus 5.6:

```python
max_tokens=128000,
output_config={
    "effort": "xhigh",
    "task_budget": {"type": "tokens", "total": 200000},
},
betas=["task-budgets-2026-03-13"],
```